**Q: Since I already keep an `events/stream` open to my MCP server, will tool-list changes and progress updates come through it too?**

They won't. Under SEP-3415 (Final, created 2026-10-05), a push stream in the MCP Events extension is logical: it is the sequence of messages tagged with one subscription's ID, and it carries only that subscription's `notifications/events/*` messages. It is not a general server-to-client channel. `notifications/tools/list_changed`, `notifications/resources/updated`, progress and logging keep using the core protocol's mechanisms and are unaffected by the extension. On stdio you may see them interleaved, because the stream shares stdout with all other server messages, but they are not part of it. SEP-3415 preserves the accepted design, while the current MCP specification holds the authoritative rules.